At a logistics company, the Claude Code plugins sit in two small folders inside an enormous repository that also holds dozens of services. Tomás, a platform engineer, doesn't want the whole tree checked out just to reach those folders.

The `--sparse <paths...>` flag of `claude plugin marketplace add` is meant for monorepos like this one. When Claude Code adds the marketplace, the place plugins are installed from, the flag limits the git checkout to the directories he lists:

```bash
claude plugin marketplace add your-org/your-monorepo --sparse .claude-plugin plugins
```

The flag works only with `github` and `git` sources, the two types that Claude Code clones. Tomás's `owner/repo` form creates a `github` source, so it qualifies. A hosted `marketplace.json` URL or a local path doesn't, and the command refuses `--sparse` when it's combined with `--claudeai`.